**When an outsider to the lawsuit is asked for documents**

Relevance, burden, privilege, and place of compliance (geographic reach) are the objections usually considered when someone wants a company's documents for a civil case in which that company is not a party. This situation is called a third-party document subpoena in `subpoena-triage`, the skill in the litigation-legal plugin of Anthropic's claude-for-legal repository that triages subpoenas served on a company. It is one of five types that the skill distinguishes.